**There seem to be two ways to list Claude models on Amazon Bedrock. Do they return the same thing?**

They return different kinds of ID. The AWS CLI command prints inference profile IDs, the ones you can call from the region you name:

```bash
aws bedrock list-inference-profiles --region us-west-2
```

Substitute your own region for `us-west-2`. An inference profile ID is a prefix, a period and a base ID, such as `global.anthropic.claude-opus-5-5` for Claude Opus 5.5.

Boto3's `list_foundation_models(byProvider="anthropic")` gives the base model IDs of all Claude models available through Bedrock, such as `anthropic.claude-opus-5-5`. Use it to see which models are offered, and use the CLI listing when you want a value to put in a request. In most AWS regions, a base ID passed without a prefix fails with an HTTP 400 error.